Pause, hand off, resume: this cycle repeats whenever Claude's sandboxed Python reaches one of your tool functions. The Claude API emits a `tool_use` block, waits for the developer's result, and then lets the code continue. The script may hold many calls along with logic that prepares inputs or cleans up outputs, and Claude receives the final output and proceeds once all execution is done. The mechanism is programmatic tool calling, available with code execution tool version `code_execution_20260120` or later.